**Q: Fastmail calendar tools for Claude: which ones exist?**

Six tools in the Fastmail MCP server deal with calendars: `list_calendars`, `search_events`, `compose_event`, `create_event`, `rsvp_event` and `delete_event`. Note that `compose_event` and `create_event` appear as two separate entries. The server is listed in the Claude marketplace for Fastmail customers and accounts, and MCP is the open standard for how AI clients talk to external data and tools. Fastmail compares it to an API alongside IMAP, CalDAV and CardDAV that is designed for AI models to use directly, and gives "what's on my calendar tomorrow?" as a sample request.